**Product upgrade first, or sandbox API migration first? We have both pending for self-hosted Claude Managed Agents on GKE.**

Your GKE version decides the order between upgrading self-hosted Claude Managed Agents and moving from the Agent Sandbox `v1alpha1` API to `v1beta1`.

On a version before 1.36.3-gke.1767000, complete the product upgrade first. Start the move to `v1beta1` only once you're sure that you'll keep the new release.

On 1.36.3-gke.1767000 or later, upgrade the server chart, but skip the `helm upgrade` that the upgrade guide gives for the sandbox chart. Follow the migration path for your GKE version in its place. Before 1.37.2-gke.1325000, that path is to hold automatic upgrades and move immediately. From 1.37.2-gke.1325000 on, it's to recover the cluster, and you don't start with the move.